**Downloading the bytes of a Claude-generated file**

To get the actual contents of a file that the assistant made through tool use, the Claude Compliance API call to use is the `/content` endpoint. It is the sibling of the metadata endpoint, `GET /v1/compliance/apps/chats/generated-files/{claude_gen_file_id}`. The two divide the work: a client that wants information about the file calls the metadata path, and a client that wants the file's bytes downloads them from `/content`.